**`projects.tags.update` is all-or-nothing**

`projects.tags.update`, the Python SDK method in the beta Admin API that sets a claude.ai project's tags for Claude Enterprise, applies a request in full or not at all. In the call below, a refusal of either `cost_code` or `team` means that neither tag is written and the project keeps the tags it had.

```python
client = anthropic.Anthropic()

client.beta.organization.apps.projects.tags.update(
    "claude_proj_01KGp4eZNug9ri4kE35RSppq",
    tags={"cost_code": "CC-2075", "team": "people"},
)
```